**Diagnosing a greyed-out feature or an empty sign-in on Claude Enterprise**

Signing in and arriving at the settings page with nothing to use means none of the member's custom roles grants any product access. For a single greyed-out or hidden feature, the text identifies the cause. Seeing "Contact your admin to request access to this feature." points to roles that lack the grant, whereas "This feature is disabled for your organization." points to the organization-level toggle, which no role can override. These are the signs of restricted capability access on Claude Enterprise plans.